# Decision guide: profiles, profile edits or federation for the `ant` CLI

The `ant` CLI calls Claude Platform with credentials from several possible sources. The right one depends on where the command runs and how many workspaces it needs.

**The workload is CI, a server or a container.** Use Workload Identity Federation (WIF), which supplies non-interactive authentication for those environments. Interactive sign-in with `ant auth login` is intended for local development and scripting on your own machine.

**You work locally across several workspaces.** Sign in to each under its own named profile, the record in which the CLI keeps a sign-in with its organization and workspace. Run `ant profile list` to see the profiles, and pick one for a single command with `--profile`:

```bash
ant auth login --profile other-ws
ant profile activate default
ant --profile other-ws models list
```

**An existing profile needs a different setting.** Edit it in place with the `ant profile` subcommands, which read and change profile state directly. `ant profile get --profile other-ws` inspects the profile named `other-ws`, and `ant profile set` writes a key. The writable keys are `workspace_id`, `base_url`, `organization_id`, `scope`, `client_id` and `console_url`.

**An existing profile should switch to another workspace for good.** Set its `workspace_id` with `ant profile set`, and then run `ant auth login` under that profile. The second command is what issues a token for the new workspace.